**I'm logging every message from `query()` in the Claude Agent SDK. How can I tell that Claude actually invoked my skill?**

Watch for a Skill tool use. When Claude invokes a skill, meaning a capability packaged as a `SKILL.md` file, the invocation shows up in the message stream as a use of the Skill tool. The tool calls that Claude makes while running the skill come after it.

Take a `security-check` skill and the prompt "Check this project for security issues", with `Read`, `Grep` and `Glob` pre-approved. The stream shows the Skill tool use, then Read calls on the project files, and the run ends with a `success` result whose text carries the findings.